Lead volume versus the prior period is one of the funnel conversion measures in the growth-pulse skill, which belongs to Anthropic's small-business plugin (repository anthropics/knowledge-work-plugins). The skill's default thresholds rate it green when flat or growing, yellow when down 0% to 20%, and red when down more than 20%. As with the skill's other cutoffs, these are small-business defaults meant to be tuned to the owner's actual targets.